A vault credential authenticates a Claude Managed Agents session to an MCP server behind an MCP tunnel, because the tunnel (Claude Platform, research preview) only carries traffic and does not authenticate to the server. It is needed when the server requires OAuth or a bearer token. In the Claude Console, click **Connect** on the server's card to save one in a vault. When the card reads **Needs vault** instead, add a vault under **Credential vaults** with a credential for the **Resolves to** URL, the server's full tunneled address. Servers with no authentication need neither step.